**Brand24 in the Claude marketplace**

Brand24 is an app listed in the Claude marketplace with the tagline "Analyze online discussions". Its subject is social listening, meaning the analysis of what people say online about a brand, a competitor or a campaign. The app makes these insights available through conversations in Claude, and the answers draw on the user's own Brand24 data.

The app replaces three kinds of work with a question. A user would otherwise dig through dashboards, export reports or analyze mentions by hand. With the Brand24 app, that user asks Claude about a brand, its competitors or its campaigns and receives an answer based on the Brand24 data.

Four groups are named as the audience: marketers, PR specialists, agencies and analysts. For all of them, the listing says that the app helps turn online conversations into actionable insights in seconds.

The app provides four tools:

- `brand24_account_events`
- `brand24_project_stats`
- `brand24_project_sources`
- `brand24_topics_overview`

The Brand24 listing also makes a broader claim about the result. It says that the app makes Claude "more than just an AI assistant" and turns it into a source of real-time brand, market and competitor intelligence. According to the listing, this intelligence is powered by the user's Brand24 projects.